Granting control over customer-managed encryption keys (CMEK) on Claude Platform on AWS through the platform's own IAM actions affects bookkeeping only. Those actions work on the list of AWS KMS key ARNs that the organization has registered, and they leave the keys in AWS KMS as they are, with no creation, change, or disabling. Adding an ARN to that list is done with `POST /v1/organizations/external_keys`, and the encryption key action that permits it is `RegisterKey`.